"Admin and system activities" is one of the two activity categories that the Claude Platform Compliance API tracked when Anthropic announced it on March 30, 2026. The term refers to actions that modify access to resources or the configuration of resources. Anthropic's examples are adding a member to a workspace, creating an API key, updating account settings, and modifying entity access.